**Q: I've been through one round of testing and feedback with skill-creator. What exactly happens in each round after that?**

The skill-creator skill in Anthropic's claude-plugins-official repository gives Claude a five-step iteration loop:

1. Apply the improvements to the skill.
2. Rerun all test cases into a new `iteration-<N+1>/` directory, including the baseline runs used for comparison.
3. Launch the reviewer (the results viewer, `eval-viewer/generate_review.py`) with `--previous-workspace` pointing at the previous iteration.
4. Wait for the user to review and say they're done.
5. Read the new feedback, improve again and repeat.

When the viewer is launched for iteration N, from iteration 2 onward, the flag takes this form:

```bash
--previous-workspace <workspace>/iteration-<N-1>
```